**Since nobody at Anthropic reviews our Linked billing app (we're invoiced for API usage), can client authentication wait until after launch?**

It can't. Client authentication has to be set up before you publish a Linked billing app, and that requirement holds for organizations with invoiced billing as well. Invoiced billing means that Anthropic invoices you for API usage and you don't buy prepaid credits.

The exemptions you get are specific: Anthropic doesn't review the app, you prove no domain, the app needs no homepage, and the rule for redirect URIs doesn't apply. Client authentication isn't among them. Finish it while the app is still in testing, then publish from the Claude Console. Linked billing belongs to Claude Platform OAuth, which is in beta, so its behavior can change.